**Which permission mode a new interactive Claude Code session uses**

Open an interactive Claude Code session in the terminal or in VS Code on v2.1.283 or later, and the built-in starting permission mode doesn't depend on your plan or provider. In every case it is auto mode, where Claude executes without routine permission prompts while a classifier reviews actions. Settings such as `permissions.defaultMode` can change the starting mode. Before v2.1.283, only Pro, Max, Ultra, and Team plans had this built-in starting mode.